Designing a dashboard card for meeting recaps, Lucía needs to know which fields she can display: a title, times, action items, perhaps tags.

The Zoom plugin's AI Companion Integration guide, in Anthropic's `knowledge-work-plugins` repository, shows an example response from Zoom's meeting summary endpoint, `GET /v2/meetings/{meetingUUID}/meeting_summary`. At the top level it holds `meeting_uuid`, `meeting_id`, `meeting_topic`, `meeting_start_time`, `meeting_end_time`, `summary_start_time` and `summary_end_time`. The AI-written material sits in a `summary_content` object:

```javascript
"summary_content": {
  "summary": "The team discussed Q1 roadmap priorities...",
  "next_steps": [
    "John to finalize design specs by Friday",
    "Sarah to schedule customer interviews"
  ],
  "keywords": ["roadmap", "Q1", "design", "customers"]
}
```

Lucía can use `meeting_topic` as the card's heading and `summary` as its body. The `next_steps` list becomes the action items, and `keywords` supplies the tags.